**So I got the Zoom plugin's macOS Video SDK join sample into my app. I assume it still leaves me to deal with things like denied permissions and people swapping devices?**

That's right. The macOS Session Join Pattern in the Zoom plugin (anthropics/knowledge-work-plugins) covers the token fetch, SDK initialization, delegate assignment, join and media start, and then gives two notes.

The first reads "Keep media start/stop tied to session callbacks." In other words, let the session's callbacks govern when video and audio begin and end.

The second reads "Handle desktop device switching and permission denials cleanly." The Swift function itself contains no code for device changes or refused permissions, so your macOS app has to supply that handling.